Diego was building an editor add-on on top of the Claude Code SDK. Its settings panel showed an effort dropdown, and he kept a hand-written table of which models accepted which levels. The table went stale whenever the model lineup changed.

SDK model info can replace that table. In Claude Code 2.1.49 (February 19, 2026), the model info available to SDK consumers gained three fields for discovering model capabilities:

- `supportsEffort`
- `supportedEffortLevels`
- `supportsAdaptiveThinking`

Diego rewired the panel to read them. He showed the dropdown based on `supportsEffort`, filled its choices from `supportedEffortLevels`, and consulted `supportsAdaptiveThinking` before displaying anything about adaptive thinking. The fields were introduced in 2.1.49, so his add-on listed that as the minimum version for the panel.